The ShipBob connector for Claude, according to ShipBob's marketplace listing, lets merchants manage and get answers about their fulfillment operations in seconds, without opening a dashboard. The listing says a merchant can ask questions and get back data that would otherwise require building a report. It also says orders and inventory can be managed without switching tools.